**`session_id` in Archive Session on Amazon Bedrock**

`session_id` is the single path parameter of Archive Session, the beta Claude API endpoint that archives a Managed Agents session on Amazon Bedrock. It is a string holding the unique identifier of the session to archive, and it sits between `sessions/` and `/archive` in the route:

```
POST /anthropic/v1/sessions/{session_id}/archive
```

An example value is `sesn_011CZkZAtmR3yMPDzynEDxu7`, which begins with `sesn_`.